**Code review: porting a vault credential script to Google Cloud (Anthropic managed)**

A teammate has a curl script that creates a vault credential (a stored secret in the Managed Agents beta) on the Claude API, and is moving it to Google Cloud (Anthropic managed). The draft changed only the host and needs two corrections:

```bash
# Draft, needs changes
curl https://claude.googleapis.com/v1/vaults/$VAULT_ID/credentials \
    -H "Authorization: Bearer $ANTHROPIC_API_KEY"
```

**Comment 1, the path.** On Google Cloud the project ID and the workspace ID are segments of the URL. After them comes `/invoke`, and only then the regular API path, `/v1/vaults/$VAULT_ID/credentials`.

**Comment 2, the bearer value.** Use an access token from Google application default credentials, which `gcloud auth application-default print-access-token` prints.

The approved version:

```bash
curl https://claude.googleapis.com/v1/projects/$ANTHROPIC_GOOGLE_CLOUD_PROJECT/locations/global/workspaces/$ANTHROPIC_GOOGLE_CLOUD_WORKSPACE_ID/invoke/v1/vaults/$VAULT_ID/credentials \
    -H 'Content-Type: application/json' \
    -H 'anthropic-version: 2026-10-21' \
    -H 'anthropic-beta: managed-agents-2026-04-01' \
    -H "Authorization: Bearer $(gcloud auth application-default print-access-token)" \
    -d '{
          "auth": {
            "token": "bearer_exampletoken",
            "mcp_server_url": "https://example-server.modelcontextprotocol.io/sse",
            "type": "static_bearer"
          },
          "display_name": "Example credential",
          "metadata": {
            "environment": "production"
          }
        }'
```

**Comment 3, two different tokens.** The Google token in `Authorization` authenticates this call. The `token` inside `auth` is the secret being stored for the MCP (Model Context Protocol) server at `mcp_server_url`, under the type `static_bearer`.

**Comment 4, what to look for afterward.** The sample Create a Credential response for this body repeats `display_name` and `metadata` exactly as sent. It shows `archived_at` as `null`, meaning the credential isn't archived, and gives `created_at` and `updated_at` one identical RFC 3339 timestamp.